Data, access, and infrastructure are the more common blockers for enterprise projects that build AI agents, in Anthropic's view. A delay caused by the agent itself being too hard to build is the rare case by comparison. Anthropic makes this claim in a piece whose title points at the third of those blockers: "Don't let infrastructure slow down your agent build."